**I assumed every tool call could go through one handler that returns a string. Does a tool search loop need to treat the search call differently?**

It does. The Python loop in the Claude Cookbook recipe "Tool search with embeddings" (November 24, 2025) branches on the tool name. A call to the `tool_search` meta-tool is answered with a list of `tool_reference` blocks, which name the discovered tools. Any other tool is executed by the application, and its result goes back as a JSON string.

```python
if tool_name == "tool_search":
    tool_references = handle_tool_search(tool_input["query"], tool_input.get("top_k", 5))
    tool_results.append(
        {"type": "tool_result", "tool_use_id": tool_use_id, "content": tool_references}
    )
else:
    mock_result = mock_tool_execution(tool_name, tool_input)
    tool_results.append(
        {"type": "tool_result", "tool_use_id": tool_use_id, "content": mock_result}
    )
```

`handle_tool_search` runs the semantic search, and `mock_tool_execution` is the recipe's demo stand-in for real services. Requests carry the beta header `anthropic-beta: advanced-tool-use-2025-11-20`.